**Q: I'm building a cleanup tool in Go that shows our organization's external keys and removes the ones I pick. I assume deleting hands me back the key object?**

Deleting returns a dedicated response type. In the Anthropic Go SDK, the beta method `client.Beta.Organization.ExternalKeys.Delete` takes a context and the external key's ID, sends DELETE /v1/organizations/external_keys/{external_key_id}, and returns `*anthropic.BetaOrganizationExternalKeyDeleteResponse`.

For the listing step, call `client.Beta.Organization.ExternalKeys.List` with an `anthropic.BetaOrganizationExternalKeyListParams`. It sends GET /v1/organizations/external_keys and returns `*pagination.PageCursor[anthropic.BetaExternalKey]`.

```go
// query: anthropic.BetaOrganizationExternalKeyListParams
page, err := client.Beta.Organization.ExternalKeys.List(ctx, query)

// resp: *anthropic.BetaOrganizationExternalKeyDeleteResponse
resp, err := client.Beta.Organization.ExternalKeys.Delete(ctx, externalKeyID)
```